Product blurbs for a handmade-candle shop are supposed to come from Claude, yet the Java developer cannot assign the reply to a string. Calling `text()` on a piece of the response gives something that still has to be unwrapped.

In the Anthropic Java SDK, a `Message` returned by the Claude API holds content blocks, the individual pieces of a reply, reached through `message.content()`. The name `text()` appears at two levels. On a content block, its result is checked with `ifPresent`, which passes along a text block when there is one. On that text block, `text()` gives the actual words.

```java
message.content().forEach(contentBlock ->
    contentBlock.text().ifPresent(textBlock -> IO.println(textBlock.text())));
```

The shop's code can replace the print call with whatever stores the blurb. `IO.println` is JDK 25 style; on an earlier JDK, use `System.out.println` instead.